**Q: If a translator agent obeys every rule in the Claude Code Migration Kit rulebook, the output should be correct, shouldn't it?**

A: No, and the kit's Run 1 (toml 0.10.2, Python to TypeScript, 2026-06-10) showed why. Its Step 2 bakeoff compared a rule-following translator with a native one, and in 1 of 14 material differences both were wrong. There, the rule-following translator silently emitted corrupted output, `"01xundefined"`, where Python crashes. That translation was fully legal under the rules as they stood before amendment. The run notes say this bug class would have replicated across the whole fan-out, the stage where the files are translated against the rulebook. After the bakeoff, 10 amendments were applied at the gate.